**Q: Self-hosted sandbox: my agent wrote to memory, but another session doesn't see the change yet. Is it lost?**

The likely explanation is that no sync has happened yet. On self-hosted sandboxes in Claude Managed Agents, a memory store's directory isn't a live mount. Your environment worker downloads each attached store into the sandbox before the agent's tools run, then keeps that local copy synced with the store. A change reaches the store, and therefore other sessions, only at a sync. Memory stores are in beta, and self-hosted sessions can't use them on Claude Platform on AWS or on Claude Models on Google Cloud (Anthropic managed).